`/status` in Claude Code confirms whether a session is using your organization's LLM gateway. Start `claude` from the shell where you exported the gateway variables so that it inherits them, send a message, and then run the command. On the **Status** tab, the `Anthropic base URL` line should show the gateway address; if the line is absent, the variable didn't reach the session. An `Auth token` or `API key` line that names the variable you set shows the gateway credential is active rather than a saved claude.ai login.